Anthropic's guide "Deploying Claude across your organization" opens its getting-started advice with a claim about where Claude Cowork fits. It says every function has work that is high-volume, information-dense and process-driven, and that this is exactly the shape of work office agents like Claude Cowork are good at. The guide suggests a three-step approach for teams: start with a pilot, evaluate the results, and scale from there.